One year is the most that a Claude Tag connection to Atlassian Cloud can run on the same credential, since Atlassian caps the lifetime of its API tokens at that length. An admin should schedule a replacement while the current token is still valid, generating a fresh one and swapping it in. This rotation is done on the credential of the Jira & Confluence connector, ahead of the existing token's expiry.